**I thought tool approvals were enforced no matter what code runs the tools. Why would the SDK version of my worker matter on a self-hosted Claude Managed Agents server?**

Because the worker's handling of those calls differs between SDK versions. A worker built on the latest version of the SDK waits for approval before it runs a tool call that needs approval, and it never runs a call that a policy denies. A worker built on an earlier version runs every tool call as soon as it arrives, which includes calls still awaiting approval and calls that were denied.

If you run an SDK worker against your self-hosted server, build it on the latest SDK version, and rebuild any worker that was made with an older one.